**Total beginner here, writing from Tashkent. Does Claude even reach this part of the world?**

It does. Uzbekistan is a supported location, so you can access Claude from Tashkent. The other Central Asian countries where Claude is available are Kazakhstan, Kyrgyzstan, Tajikistan and Turkmenistan. Across the Caspian Sea, the three Caucasus countries of Armenia, Azerbaijan and Georgia are supported as well, for a total of eight countries in the Caucasus and Central Asia. Each one is named in the Claude Help Center article "Where can I access Claude?", which covers supported locations worldwide.